**Why model family alone doesn't decide an advisor pairing**

Opus 4.6 sits below Sonnet 5 and Haiku 5.5, and Sonnet 5.5 sits above Opus 4.8, when Claude Code decides which model may advise which in its deprecated advisor tool. From the top down, the order of main models is Fable 5.2, Fable 5.1, Fable 5, Opus 5 or later, Sonnet 5.6, Sonnet 5.5, Opus 4.7 or Opus 4.8, Sonnet 5 or Haiku 5.5, Opus 4.6, Sonnet 4.6, and Haiku 4.5. The second model that Claude consults can't be lower than the session's main model. This order is Claude Code's capability ranking for the advisor role.